Newly applied grants need time, so a finished Terraform run for Google Cloud customer-owned storage in Enterprise Frontier Safeguards (beta) is followed by a 10-minute pause. Use it to save the `terraform apply` command along with the whole folder holding `customer-bucket-setup-gcs.tf`: a passed test or an activated bucket ends the command's display in the Claude Console. When the wait is over, either activate the bucket through the Admin API or click **Test setup** in the Console and watch for **Ready**.